# Troubleshooting identity-provider sign-in in Claude Desktop on 3P

These entries apply to Claude Desktop on third-party (3P), version 2.7032.0 or later, where the `inferenceIdpOidc` object describes your OpenID Connect provider. Its `bearerTokenType` attribute selects ID-token mode (`id_token`, the default) or access-token mode (`access_token`).

**Users sign in again each time the token expires.** Check whether you set `scopes` yourself in ID-token mode. An unset `scopes` makes browser sign-in request `openid profile email offline_access`, but a custom space-separated list gets no automatic `offline_access` in this mode. Add it to the list.

**The authorization server rejects `offline_access` as an unknown scope.** In access-token mode, the boolean `appendOfflineAccess` defaults to true and adds that scope so the provider returns a refresh token for silent refresh. This rejection is the only reason to set it to false. When you do, put the server's own refresh-token scope in `scopes`.

**Users had to sign in again after a configuration change.** Expect this if you changed `resource`, the attribute that sets the access-token audience of the gateway or proxy as an https URL or an AD FS relying-party identifier. Confirm while you are there that the attribute belongs in your configuration: it is meant only for `bearerTokenType` set to `access_token` and a provider that supports RFC 8707, and Entra ID deployments leave it unset.

**The app rejects the sign-in callback because of its referrer.** The authorization URL's host is accepted as the referrer, and other hosts need to be listed. Open the app log, which names the rejected host, and add that hostname to `additionalRedirectReferrerHosts`. Separate several hostnames with spaces.